Part 0 of the `cold-start-interview` skill, in the `legal-builder-hub` plugin from anthropics/claude-for-legal, asks who will use the plugin day to day and offers three numbered roles. Option 1 is a lawyer or legal professional, meaning an attorney, a paralegal, or legal ops working under attorney oversight. Option 2 is a non-lawyer with attorney access, such as a founder, business lead, contracts manager, HR or procurement person who can consult an in-house or outside attorney. Option 3 is a non-lawyer without regular attorney access, someone handling the matter alone.